An engineering director at a logistics company has watched her teams adopt coding agents, and she now wants to hear from someone who has managed the same shift from the inside. Her questions concern checking code, deciding who is responsible for it, and choosing whom to bring onto the team.

A recorded Code with Claude session covers that ground. Fiona Fung, Director of Engineering for Claude Code, gave the talk on running an AI-native engineering organization. In it she walked through what broke at Anthropic, and the session's description names three areas: review, ownership and hiring. She also covered the norms that Anthropic had to rewrite to keep shipping. Those three areas match the director's three questions, and the account comes from Anthropic's own experience. The director can watch the recording from the session's page on claude.com, at https://claude.com/code-with-claude/session/sf-running-an-ai-native-engineering-org.